**Bedrock Managed Agents via Terraform: which resource names for the agent and its memory?**

The beta `anthropics/anthropic` provider gives Claude Managed Agents on Amazon Bedrock its own resource types, each with `bedrock` in the name:

- `anthropic_beta_bedrock_agent` for an agent
- `anthropic_beta_bedrock_memory_store` for a memory store
- `anthropic_beta_bedrock_memory` for a memory

Use only the Amazon Bedrock types on that platform, not `anthropic_beta_agent`, `anthropic_beta_memory_store` or `anthropic_beta_memory`. The Terraform Registry has the complete list of types.

In the provider block, set `platform = "bedrock"`, `aws_region` and `aws_account_id`, and leave out `organization_id`. Unset `AWS_BEARER_TOKEN_BEDROCK` first, because the provider stops if it is set, and run Terraform as an IAM role rather than an IAM user.